When a Model Context Protocol (MCP) client wants a server to run one of the tools it provides, the client sends a JSON-RPC request. Under MCP version 2026-07-28 that request must contain the version marker `jsonrpc: "2.0"`, an `id` of type `RequestId`, a `method` string and a `params` object of type `CallToolRequestParams`. Leaving out any of the four breaks the schema. The method string for invoking a tool is `"tools/call"`, and the whole message is called a `CallToolRequest`.